**First steps for Claude Tag: permissions, distribution, telemetry**

Claude Tag queries a warehouse as a service account, and Anthropic's data team advises deciding what that account can read before writing a line of agent code, because widening access later is much easier than clawing it back. For distributing skill files, the team says to pick mounted-repo or skills-over-MCP and verify freshness end-to-end: change a skill file and confirm Claude Tag picks it up within the SLA. It also advises logging the structured event on the very first question. This guidance dates from August 13, 2026.